An empty bridge log after an @mention points upstream: Slack is not reaching the Slack × Claude Managed Agents bridge from anthropics/claude-quickstarts. The setup guide names two causes for a total absence of `/slack/events` POSTs, unsaved Event Subscriptions and Socket Mode being on. To confirm that those POSTs are missing, query ngrok's request log:

```bash
curl localhost:4040/api/requests/http
```